Checking how a change will affect GCP costs, and having savings recommendations applied automatically, are the two jobs handled by one plugin in the Claude plugin marketplace. It carries out the cost-impact review and the automatic application of recommendations by means of a command-line tool, the followrabbit CLI. That plugin is Followrabbit, which is aimed at cloud cost optimization for GCP infrastructure.